**Q: We set `modelPricing` in Claude Code, but `/model` still lists the public prices. Did the deployment fail? And once it works, can I treat `/usage` as our exact bill?**

The answer to the second question is no, and the picker tells you nothing about the first. The `/model` picker keeps showing list price per million tokens even while `modelPricing`, the managed setting for reporting at your contracted rates, is active. To check the deployment, run `/usage` and see whether the `Estimated cost` line says `at your organization's configured rates`.

As for accuracy, the setting brings the figures in `/usage`, the status line and OpenTelemetry onto your contract's rates, yet they are still estimates. Use your organization's billing records when you need the authoritative amount.